`resized_size()` is a reference implementation from Anthropic's public docs, and the Claude Cookbook's Python zoom tool notebook uses it to pre-resize images before sending them to Claude. After that step, the pixel coordinates Claude emits map 1:1 onto the image the developer holds. The mapping matters because the zoom tool, which crops and magnifies a region, takes absolute pixel coordinates:

```
zoom(x1, y1, x2, y2)
```